Sometimes the right move for an Owner after a Claude Enterprise MCP tunnel leak is to leave all certificates in place, reach the Anthropic account team, and go on checking tokens. That holds only when every condition is met: a proxy may serve an old or new certificate authority (CA) that the fingerprint command didn't print (going back to the old CA counts), the proxy that might serve it is running, and nobody recorded the fingerprint. Under this unrecorded-CA exception, the CA explains exactly one certificate when the expected list is compared.